**My import ended with "Import failed" and `IMPORTER_EXIT`. Does that mean my claude.ai export is corrupt?**

Not necessarily. Your export can still be valid. The import wizard in Claude Desktop on third-party (3P) shows a code like `IMPORTER_EXIT` when an import fails and it has no specific message for the cause. The code comes with one of three messages: **Import failed**, **Your claude.ai export didn't import**, or **Couldn't import this export**. One case adds an instruction. If signing in to claude.ai is the only way you can import, as when your administrator lists the organizations you may import from, the message tells you to sign in and fetch the export again.